**Planning conversation: adding memory to an existing Managed Agents product**

Two engineers discuss a coding assistant that runs on Claude Managed Agents.

**Priya:** Users keep re-explaining their repository conventions.

**Tomas:** By default a session has no carry-over. It opens with a fresh context, and its state is gone once it ends. A memory store, a workspace-scoped set of text documents, lets the agent retain preferences, conventions, earlier mistakes and domain context.

**Priya:** We run `claude-sonnet-4-6`. Do we need to switch models?

**Tomas:** No, it is supported. So are `claude-sonnet-5`, `claude-sonnet-5-5` and `claude-sonnet-5-6`. For Haiku the choices are `claude-haiku-4-5-20251001` and `claude-haiku-5-5`. Opus has `claude-opus-4-5-20251101`, `claude-opus-4-6`, `claude-opus-4-7`, `claude-opus-4-8`, `claude-opus-5`, `claude-opus-5-5` and `claude-opus-5-6`. The list finishes with `claude-fable-5`, `claude-fable-5-1`, `claude-fable-5-2`, `claude-mythos-preview`, `claude-mythos-5`, `claude-mythos-5-1` and `claude-mythos-5-2`.

**Priya:** What is the release status?

**Tomas:** Beta on each platform that offers it: the Claude API, Amazon Bedrock, Claude Platform on AWS, and Claude Models on Google Cloud (Anthropic managed).

**Priya:** And retention?

**Tomas:** It is not eligible for zero data retention, or ZDR, apart from self-hosted Managed Agents under Legacy ZDR. Sessions are stateful, and transcripts persist until we delete them.

**Priya:** Our session code sends the `managed-agents-2026-04-01` beta header. Does attaching a store change that?

**Tomas:** It stays. Attaching happens on a session endpoint, and session endpoints use `managed-agents-2026-04-01`. The `agent-memory-2026-07-22` header belongs on memory store calls, except on Amazon Bedrock, where those calls use `managed-agents-2026-04-01` as well. Sending both on one memory store call returns a `400`.